Managing files, folders, and user information inside a Kiteworks environment is something an AI assistant can do once it has a route into that environment. For Large Language Model (LLM) applications, one such route runs over the Model Context Protocol (MCP) and is supplied by the Kiteworks MCP Server. The plugin's Claude marketplace listing claims that it grants these abilities while keeping security at an enterprise-grade level.